**`resized_size` must be told the model's tier (Python)**

`resized_size`, Anthropic's reference helper for the size Claude resizes an image to, takes limits that have to match the model's resolution tier. The defaults, `max_edge=1568` and `max_tokens=1568`, are for the standard tier. High-resolution-tier models need `max_edge=2576` and `max_tokens=4784`. A result equal to the input means the image already fits and needs no resize.

```python
import math

def count_image_tokens(width: int, height: int) -> int:
    return math.ceil(width / 28) * math.ceil(height / 28)

def resized_size(
    width: int,
    height: int,
    max_edge: int = 1568,
    max_tokens: int = 1568,
) -> tuple[int, int]:
    def fits(w: int, h: int) -> bool:
        return (
            math.ceil(w / 28) * 28 <= max_edge
            and math.ceil(h / 28) * 28 <= max_edge
            and count_image_tokens(w, h) <= max_tokens
        )

    if fits(width, height):
        return (width, height)
    if height > width:
        resized_h, resized_w = resized_size(height, width, max_edge, max_tokens)
        return (resized_w, resized_h)

    aspect_ratio = width / height
    lo, hi = 1, width
    while lo + 1 < hi:
        mid = (lo + hi) // 2
        if fits(mid, max(round(mid / aspect_ratio), 1)):
            lo = mid
        else:
            hi = mid
    return (lo, max(round(lo / aspect_ratio), 1))
```